**All I have is a coworker's email address, and I need their user ID in our organization. Do I have to download every member and search the list myself?**

There's no need to fetch everyone. The Claude API's List Users endpoint, `GET /v1/organizations/users`, has an optional `email` query parameter that filters by user email. Its value is a string in email format.

```bash
curl "https://api.anthropic.com/v1/organizations/users?email=user@example.com" \
    -H 'anthropic-version: 2026-10-21' \
    -H "Authorization: Bearer $ANTHROPIC_API_KEY"
```

The response keeps the list shape, so look inside the `data` array. Each user object there has an `id`, which is the value you're after, along with the person's `name`, `role` and `added_at` join time.